**My Skill's `name` is `q3-rollup`, which looks cryptic in lists. Can I show something friendlier, and what happens if I don't?**

Set `display_name` when you create the custom Skill through the Claude API. It is a separate, optional value, and an explicit one can run up to 255 characters, well beyond the 64-character cap on the `name` field in `SKILL.md`.

Leave it out, and the display name is derived from the `name` in `SKILL.md`, in your case `q3-rollup`.

Uniqueness isn't required. Several Skills in one workspace can carry the same `display_name`, so don't treat it as an identifier.